**Q: Which Claude API endpoint shows my organization's current Compliance Settings?**

Send a GET request to `/v1/organizations/compliance_settings`. The Claude API reference calls this operation Get Compliance Settings, and its job is to retrieve the Compliance Settings of your organization.

```
GET /v1/organizations/compliance_settings
```

The HTTP method matters because this one path serves two operations. GET retrieves the settings, while POST to the identical path is a separate operation, Update Compliance Settings, which changes them. When you only want to look at the current configuration, GET is the method to use.